**Cleaning up a config before testing Claude with our OpenAI client. Which OpenAI request fields are dead weight?**

Claude's OpenAI SDK compatibility layer ignores a sizeable list. Among the generation controls, `seed`, `presence_penalty`, `frequency_penalty` and `logit_bias` do nothing. The probability fields `logprobs` and `top_logprobs` are ignored too, and `logprobs` in the response is always empty. It also ignores `metadata`, `user`, `store`, `service_tier`, `prediction`, `audio` and `modalities`. Removing these won't change what Claude generates. The thing to check is code that depends on them: a test that counts on `seed` for repeatability, or on `logit_bias` to suppress a word, loses that control when the request goes to Claude.